Refactoring at large scale, engineering complex systems, computer use and work that leans heavily on vision are all typical jobs for one Claude model. It reads images as well as text but replies only in text. It can hold up to 1M tokens of context, and a synchronous Messages API response from it tops out at 128K tokens. These specifications belong to Claude Opus 5.6, ID `claude-opus-5-6` on the Claude API.